Installing the SDK is only half of the dependency setup when calling Claude from Rust, because the quickstart program also runs on an async runtime. After a project has been created and entered, add one crate for each role. The Claude API client comes from the Anthropic Rust SDK, whose crate name is `anthropic`. The runtime is `tokio`, requested with the flag `--features macros,rt-multi-thread`.

```bash
# create the project
cargo new claude-quickstart && cd claude-quickstart
# Anthropic Rust SDK
cargo add anthropic
# async runtime
cargo add tokio --features macros,rt-multi-thread
```